**Approving every "Needs approval" action yourself**

If you want to sign off personally on each use of a connector tool whose permission is "Needs approval," choose "Manually approve," the Manual mode of Claude Cowork. Claude then stops and shows a request that you review and either Allow or Deny. Tools marked "Always ask" prompt you too. A tool you have set to "Always allow" goes through as approved, while one set to "Blocked" is refused.